A logistics engineer has handled the cases where a carrier's service answers with a failure code. Two gaps remain: sometimes the service never answers in time, and sometimes something breaks that he did not foresee.

Both are covered by `_handle_api_error`, the shared error-formatting helper shown in the Python MCP Server Implementation Guide of Anthropic's mcp-builder skill (anthropics/skills repository). After its checks for HTTP status errors, the function ends this way:

```python
elif isinstance(e, httpx.TimeoutException):
    return "Error: Request timed out. Please try again."
return f"Error: Unexpected error occurred: {type(e).__name__}"
```

An `httpx.TimeoutException` yields "Error: Request timed out. Please try again.", which tells the caller what to do. Any other exception yields "Error: Unexpected error occurred:" followed by the exception's type name, read from `type(e).__name__`. Both keep the "Error:" prefix, so they match the formatting of the helper's other messages.